A gap in event traffic during a Claude Messages API stream with tools doesn't by itself mean that the connection has stalled. The model may be generating the value of a tool argument, for instance the `location` of a `get_weather` call, and nothing for that argument is sent until the key and value are complete. They then go out as multiple `content_block_delta` events of chunked partial JSON. The cause is the API's default buffering of each key and value in `input`.